**Web fetch tool eligibility**

The `web_fetch` tool in the Claude Messages API returns fetched web content in the API response. It is eligible for zero data retention (ZDR) but not for HIPAA readiness. By default, `web_fetch_20260209` and later versions are ineligible for Legacy ZDR and the beta Enterprise Frontier Safeguards ZDR, because their dynamic filtering relies on code execution. To turn the filtering off, set this on the tool:

```json
"allowed_callers": ["direct"]
```

Website publishers might retain request data, such as fetched URLs and request metadata, under their own policies.